Sticky routing is the part of server-side fallback that skips the first model on later turns of a conversation, and it does so when those later requests keep the `fallbacks` field. The saving is direct: an attempt skipped by sticky routing isn't billed, so you avoid paying for a try that is likely to be declined. Server-side fallback is the Claude API's beta feature for retrying a refused request on another model.